A marketing lead at a small furniture retailer has watched search traffic stall and needs to hand her team a list of what to fix first. The `seo-audit` skill in the Marketing plugin, from Anthropic's GitHub repository anthropics/knowledge-work-plugins, is built for this job. Run as `/seo-audit`, it carries out a comprehensive search engine optimization (SEO) audit covering keyword research, on-page analysis, content gaps, technical checks and competitor comparison. The result is a prioritized action plan that a marketer can execute immediately, split into quick wins and strategic investments, so her team can separate short tasks from longer projects. The plugin is designed primarily for Cowork, Anthropic's agentic desktop application, and also works in Claude Code. She installs it with:

```bash
claude plugin marketplace add anthropics/knowledge-work-plugins
claude plugin install marketing@knowledge-work-plugins
```